**Claude Code says a plugin "path couldn't be checked". I assume that just means the folder is missing and the whole plugin is dead?**

Neither assumption quite holds. Claude Code asked the operating system whether the path exists and got back an error other than "not found", so it doesn't load what the path names.

How much you lose depends on which path failed. If it's one of the plugin's default component locations, such as the `skills/` folder, the `monitors/monitors.json` file or a `SKILL.md` at the plugin root, only that piece is skipped and the plugin's other components still load. If the failing path is the plugin's own directory, nothing from that plugin loads.